A beekeeping app asks Claude to save each hive's inspection notes to a file. When the beekeeper's next message asks for a summary, the file is missing. Claude wrote it with the code execution tool, which runs commands in a sandboxed container, and the second API request started in a different container. Created files carry over between requests only when the same container is reused. The response includes a `container` object with an `id`, and that ID belongs in the top-level `container` parameter of the next request. With the Python SDK, where `response1` is the earlier response:

```python
response2 = client.messages.create(
    container=response1.container.id,
    model="claude-opus-5-6",
    max_tokens=4096,
    messages=[{"role": "user", "content": "Summarize /tmp/hive_notes.txt"}],
    tools=[{"type": "code_execution_20250825", "name": "code_execution"}],
)
```

Reuse works until the container expires, 30 days after it was created.